**Is compaction a safe moment to refresh the system prompt?**

It is tempting to re-render the system prompt or swap the tool list right after history has been compacted, on the theory that validation begins from scratch. On Claude Fable 5.1 and other models with preserved thinking, where the Claude API verifies thinking blocks against what was sent, that theory is wrong. `system` and `tools` stay under the check on both sides of the compaction. Only `messages` gets a fresh start after a threshold compaction block.